Hamid's agent processes warranty claims for an appliance distributor. Each claim takes the same steps, yet later requests in a run are far larger than early ones.

This is how the Anthropic Python SDK's beta tool runner, which loops through Claude's tool calls, behaves without compaction. Every turn adds tokens to the input, so per-turn input grows linearly, token consumption runs high, and context limits can be reached quickly. In the Claude Cookbook baseline of November 24, 2025, on `claude-sonnet-4-6`, input rose from 1,537 tokens on turn 1 to 9,475 tokens on turn 37 across 5 tickets.

The SDK's `compaction_control` parameter addresses it: once a token threshold is exceeded, the model writes a summary, and the task resumes with only that summary. It suits older models or summarizing with a cheaper model, and the tutorial requires SDK 0.74.1 or later. On Opus 4.6, server-side compaction is recommended.